**Pending changes on a Claude directory listing**

Pending is how submitted edits to a published Claude directory listing appear while they wait for a reviewer. A connector author edits the listing from its submission detail page at claude.ai/directory/manage, saves the edits along the way, and then submits them for review. The changes show as pending until a reviewer approves them. Before that approval, the author can discard the pending changes.